`color-palette-generator` is a component of Color Palette Generator, the Claude plugin made by Pagespool. Its description says it is for moments when someone asks which colors go together or what color something should be. The examples given include what goes with a green sofa, what goes with navy blue at a wedding, and what color to paint the walls or the front door.